A stronger Claude model run at a lower effort setting is sometimes the cheaper configuration on the Claude API, but only an eval that scores results can reveal such a case. Projects with one, working through a keep-or-revert loop of measured changes, can therefore test combinations of model and effort early. Teams lacking an eval cannot see that case, and for them no cost change carries more risk than replacing the model, which limits how much intelligence the application can draw on. That is why model selection is ordinarily placed last among cost levers.